**Poor chunking: the "bug" example**

Poor chunking, meaning a bad way of splitting documents into pieces, can make a RAG (Retrieval Augmented Generation) pipeline built with the Claude API retrieve the wrong text. Take a document with one section on medical research and another on software engineering. A user asks, "How many bugs did engineers fix this year?" The pipeline might return the medical research text instead of the software engineering text, simply because the medical section contains the word "bug" in a different context.